**Q: I assumed a local MCP server for Claude Desktop was something hosted in the cloud that acts on its own once it's switched on. Is that right?**

No, on both counts. A local MCP (Model Context Protocol) server is a program that runs on your own computer and supplies specific capabilities to Claude Desktop through a standardized protocol. Each server exposes tools, which are the actions Claude can use to get something done. The Filesystem Server, as one example, exposes tools for tasks such as reading and moving files.

Claude uses those tools with your approval, so connecting a server makes the actions available while you remain the one who allows them.